**Decision guide: adding a Claude reranking step to RAG**

A retrieval augmented generation (RAG) system gives Claude documents from your knowledge base as context for its answers. The Claude Cookbook's RAG guide, published July 2, 2024, offers reranking as its third and final level, after basic RAG and summary indexing.

**What does the step do?** Claude takes the documents that vector search returned, reassesses them against the query and reorders them. It applies its grasp of the context and nuances of the query and the documents to improve relevance.

**When does it fit?** Consider it when you want better-targeted context than vector search gives alone. The design retrieves more documents than needed and lets Claude focus that larger pool on the most pertinent information, aiming for more accurate and contextually appropriate responses. It requires one additional Claude call per query, made before the answer is generated.

**What evidence supports it?** The guide's discussion of reranking reported these results from its recorded run:

- Accuracy went from 78% in the previous system to 85%.
- Precision improved, which was attributed to the reranker cutting the number of documents shown to the LLM.
- Mean Reciprocal Rank (MRR), a retrieval metric, was described as "likely improved" by having Claude rank each document's relevance in order. That wording is tentative.

**How far do those numbers carry?** They came from Claude 3 Haiku generating answers and Claude 3.5 Sonnet acting as judge, with the Claude Documentation as the knowledge base. The reranking code itself specifies `claude-haiku-5-5`, and absolute values are expected to differ when the evaluation is re-run on current models.